**Q: I already sign Zoom Video SDK tokens on my server with a short expiry. I believe I should still confirm who's asking before issuing one. True?**

True. The security guidelines in the Video SDK authorization reference of the partner-built Zoom plugin for Claude have three parts, and you've covered two. Generate the JWT (JSON Web Token) signatures server-side rather than exposing the SDK Secret in client code. Use short expiry times rather than long-lived tokens. The third is the one you're asking about: validate the user before generating a signature, and don't generate signatures for unauthenticated users. Your server should therefore check the requester first and sign only after that check passes.